**Q: Is it true that on Windows I can right-click my Zoom App and inspect it like a web page?**

Yes, when the option is available. According to the Debugging Guide in the Zoom plugin's `zoom-apps-sdk` skill, in Anthropic's knowledge-work-plugins repository, the Zoom client's embedded browser supports DevTools. On Windows the steps are:

1. Open the Zoom client.
2. Open your Zoom App.
3. Right-click inside the app panel.
4. Select "Inspect Element" if it is available.

The guide cautions that DevTools availability depends on the Zoom client version and settings, and that not all surfaces support it. It gives remote debugging through `chrome://inspect` in Chrome as an alternative.